**Q: I'm new to hooks in Claude Code. I connected a few MCP servers, and I'm guessing their tools need some special hook event, since they aren't built-in tools like Bash?**

They need nothing special. Tools from MCP (Model Context Protocol) servers show up as regular tools in tool events such as `PreToolUse`, so you put their names in a hook's `matcher` just as you would any other tool name.

What you have to know is the naming pattern, `mcp__<server>__<tool>`, with double underscores between the parts. For example:

* `mcp__memory__create_entities` is the Memory server's create entities tool.
* `mcp__filesystem__read_file` is the Filesystem server's read file tool.
* `mcp__github__search_repositories` is the GitHub server's search tool.

A `PreToolUse` group with `"matcher": "mcp__filesystem__read_file"` therefore fires when Claude calls that one tool.